# Runbook: authorizing an MCP server for Claude Code over SSH

This runbook covers a remote Linux host on which Claude Code has an OAuth-protected Model Context Protocol (MCP) server named `sentry` configured. It uses `claude mcp login <name>`, which runs a configured server's OAuth flow from the shell, so no session and no `/mcp` panel are required.

1. Connect to the host with `ssh -t`. The command needs an interactive terminal for the paste in step 4.
2. Start the login:

   ```bash
   claude mcp login sentry
   ```

   With no local browser available, as in an SSH session or on Linux without a display server, the command prints the authorization URL and doesn't try to open a browser.
3. Open that URL on your local machine and authenticate.
4. Copy the full redirect URL from the browser's address bar and paste it at the waiting prompt.

Should the host have a browser that Claude Code detects, you can still force the URL prompt:

```bash
claude mcp login sentry --no-browser
```

**Afterwards.** The tokens are stored securely and refreshed automatically. To clear the stored credentials, run `claude mcp logout sentry`.

**The same moves inside a session.** Signing in from `/mcp` has matching fallbacks. If the browser doesn't open automatically, copy the provided URL and open it yourself. If the redirect fails with a connection error after you authenticate, paste the full callback URL from the address bar into the URL prompt that Claude Code shows.